**Admin API keys and `org:admin`-only tokens in Terraform provider blocks**

Admin API keys, along with federation or login tokens whose single OAuth scope is `org:admin`, are organization-level credentials to the Anthropic Terraform provider. A provider block that authenticates with one of them can't include `workspace_id`. The two token types differ underneath: the login has no tie to a workspace, whereas the federation token does have one, though it can't be pinned. That workspace has to be the organization's default workspace before the federation token can manage organization webhooks.